Building strong prompts from scratch for common use cases is the last of four goals set by an Anthropic course on prompting. Before it come mastering a good prompt's basic structure, recognizing common failure modes along with the "80/20" techniques for addressing them, and understanding the strengths and weaknesses of Claude. These are the outcomes named in the README of the Prompt Engineering Interactive Tutorial, which was written for models that have since been retired.